**Q: The Claude API is rejecting requests over our workspace's encryption key, but the key looks enabled to me. How do I tell whether the key is really the problem?**

Read `error.details.error_code`, because the Messages API (`POST /v1/messages`) uses two different HTTP 400 codes for trouble reaching or using a workspace's customer-managed encryption key (CMEK):

- `cmek_key_disabled` means the key is disabled or revoked. Re-enable the key, then retry.
- `cmek_key_network_blocked` means the network access controls of the key management service blocked the request to the key. In this case the key itself may be healthy.

An enabled key together with failing requests fits the second code, which directs your attention to the service's network access controls rather than to the key's state.